Kwame's team has a test-environment alert that fires most nights, and he notices @Claude responding to alerts although nobody mentioned it. He wants that one alert ignored. With the claude-tag-oncall plugin, Claude already picks up alerts nobody asked about, so leaving something alone is an exception a person requests. The plugin's README gives the route: in the team's monitoring channel, the standing Slack channel where its alerts land, ask @Claude to "update the oncall setup" and say what should be left alone. Kwame posts "@Claude update the oncall setup" and names the alert. Claude restates the exception and saves it once Kwame confirms. The same request works when a whole channel, not only a particular alert, should be left alone.